**Worked example: reading classifier refusal availability for three teams**

Classifier refusals occur when a safety classifier declines a request to Claude and the response ends with `stop_reason` set to `refusal`. Three teams ask where their setup is listed for this behavior.

The first team uses Claude Mythos 5 on Google Cloud and wonders whether the management option matters. For this list it does not. Claude Models on Google Cloud (Anthropic managed) and Claude Models on Google Cloud (Google managed) have identical Messages API coverage of 12 models. By family, those are Claude Fable 5.2, 5.1 and 5; Claude Mythos 5.2, 5.1 and 5; Claude Opus 5.6, 5.5 and 5; Claude Sonnet 5.6 and 5.5; and Claude Haiku 5.5. Microsoft Foundry (hosted on Anthropic) lists those 12 in the Messages API as well.

The second team builds on Managed Agents and asks about Google Cloud and Foundry. Both Google Cloud platforms and both Foundry hosting options list only the Messages API, as do the two Amazon Bedrock platforms. Apart from the Claude API, the sole Managed Agents entry belongs to Claude Platform on AWS, in beta.

The third team has not chosen a cloud and wants a model whose listing holds everywhere. Claude Haiku 5.5, Claude Sonnet 5.5, Claude Opus 5 and Claude Opus 5.5 qualify. Each has Messages API classifier refusals on both Bedrock platforms, Claude Platform on AWS, both Google Cloud platforms and Foundry under either host.